After curing a frozen progress feed with a special HTTP client, the developer of a vineyard's tasting-notes tool wrote a helper that attaches that client to every request. Code review asks whether all of that is necessary.

Most of it can go. In the Claude Managed Agents PHP SDK, the streaming Guzzle transporter (an HTTP client built with `['stream' => true]`) is needed only for `streamStream()`, the call that opens a session's open-ended event stream and that the default buffered client never returns from. Other calls, including `events->send()` for a user message or a tool confirmation, keep the default client and need no `requestOptions`.

```php
$streamingClient = new GuzzleHttp\Client(['stream' => true]);

$stream = $client->beta->sessions->events->streamStream(
    $session->id,
    requestOptions: ['transporter' => $streamingClient],
);

$client->beta->sessions->events->send(
    $session->id,
    events: [
        [
            'type' => 'user.message',
            'content' => [['type' => 'text', 'text' => 'Draft notes for the new rosé']],
        ],
    ],
);
```